The dropdown menu at the top of the Claude Console's Data retention page plays two roles when you set up a customer-managed encryption key (CMEK) with AWS KMS on Claude Platform. Set it to **Organization** if the **Encryption keys** section isn't showing. Set it to a particular workspace when you're ready to choose a key under **Encryption key** and attach it there. Confirm that you picked the intended workspace, since the attachment is irreversible.